**I'm on Windows. I figured I could sign in to the Claude API's `ant` CLI inside WSL and then run my script from the regular Windows side. Will that work?**

Run the script in WSL too. On Windows, you can install the `ant` command-line tool inside Windows Subsystem for Linux (WSL) using the curl installer:

```bash
curl -fsSL https://platform.claude.com/install/ant.sh | sh
```

If you then sign in with `ant auth login` from within WSL, your code has to run in WSL as well so that it can locate that sign-in. Keep both steps in the same environment: authenticate in your WSL terminal, and launch the program that calls the Claude API from WSL.